Trying again is the opening move for several Claude Tag problems, and the form of the retry depends on what failed. Mentioning `@Claude` a second time in the Slack channel is the answer to "Couldn't check this channel just now". Repeating the request, then digging deeper if the failure continues, is how to handle "Something went wrong starting a session". Reloading is the response when the **Slack** page or a workspace or channel page displays "Couldn't load Slack scopes. Reload the page to try again."